Catching regulatory changes and catching drift in a team's own practice are two different jobs in Anthropic's privacy-legal plugin (claude-for-legal repository), and they are handled by different skills. External legal changes are the job of `reg-gap-analysis`. Internal drift, such as a newly approved data category that the privacy policy does not mention, is what `policy-monitor` looks for, and that skill states that it does not catch regulatory changes.